**Two questions about your stack before running Compose commands**

Does the stack have its own project name, and does it use Compose files beyond the standard one? The answers decide how to set up the terminal for a Docker Compose upgrade of self-hosted Claude Managed Agents. A custom name is exported as `COMPOSE_PROJECT_NAME`. Extra files mean naming the full set, counting `docker-compose.yml` and any `docker-compose.override.yml`, in a single variable. That variable is `COMPOSE_FILE`, as in `export COMPOSE_FILE=docker-compose.yml:docker-compose.egress.yml`.